Marcus keeps a lookup table in his Python service that turns Claude API failures into readable alerts, and anything missing from it shows up as "unknown failure." Before upgrading the Anthropic Python SDK, he checks which entries to add.

Version 2.19.0 (2026-12-09) added these errors:

| Error | Where it was added |
|---|---|
| `compliance_api_in_use` | compliance settings updates |
| `baa_confirmation_required` | workspace create and update |
| `inference_geo_required` | messages |

The same release added the error codes `linked_billing_required`, `media_download_failed` and `media_processing_failed`, plus error codes for JSON value limits and document text limits. Marcus puts `inference_geo_required` in the handler around his message calls and `baa_confirmation_required` in the code that creates and updates workspaces. He adds the remaining named codes to the shared table.